Some system instructions matter for one turn of a Claude conversation rather than for all of it. Claude Platform handles that case with turn-scoped system messages, which use the `clear_at` field and are in beta on all five platforms. They work on the models that accept mid-conversation system messages (not Claude Sonnet 5). An integration on Vertex AI or Amazon Bedrock passes the enabling value as a beta, and that value is `mid-conversation-system-clear-at-2026-08-21`.